**Ranking in the Connectors Directory**

The Connectors Directory, Claude's catalog of MCP servers (connectors), ranks its listings by usage, in a manner similar to other app stores. Money plays no part in Claude's recommendations: Claude doesn't take payment to recommend any connected app. There are no sponsored rankings, no paid placements, and no advertising, so a connector's position can't be purchased.